**Two ways a task budget goes wrong**

A task budget is the token allowance that a Claude Platform agent loop shares across its requests and that the model sees counting down. It has two hazards. Set too tight, it can push Claude to stop early or to reduce the scope of the task. Changed partway through a task, it invalidates the prompt cache. Choose a value above what healthy tasks need before the loop starts, leave it alone while the task runs, and confirm quality on the eval.